**Q: There's a project on my backlog that would take an engineer two weeks. Is handing the whole thing to a model realistic, or must I slice it up?**

Whole projects are where Claude Fable 5 stands out. It is particularly effective at end-to-end work that takes a person hours, days, or weeks to complete.

Long-horizon autonomy is one of its improvements over Claude Opus 4.8. Claude Fable 5 sustains productive output over extended periods, completes multiday, goal-directed runs, and retains instructions well across long, complex tasks. Plan the infrastructure accordingly: adjust client timeouts, streaming, and progress indicators before migrating, and consider checking on the run asynchronously, for example through scheduled jobs, rather than blocking on it.